`items.models` is a read-only list of strings in the Anthropic Terraform provider's `anthropic_workspace_rate_limits` data source. It gives the model names that an entry's limits apply to, aliases included. The attribute is `null` when `group.type` is not `"model_group"`. Because the list covers the models that the workspace has access to, it can differ from one workspace to another.